Who stops a payment from going out before its approval comes back? Your application must, in its own code. Consider an agent on `claude-opus-5-6` whose approval request is a slow custom tool answered with a running result, a `tool_result` with `status: "running"`. Claude continues working in the meantime and can call the payment tool early. Trusting Claude to read the result correctly isn't an adequate safeguard. This warning applies to async tools on the Messages API, supported from Claude Opus 4.8 on, for any step that needs an approval or check first.